"These instructions override default behavior" is, in substance, what Claude is told right before it reads your project instructions in a Claude Agent SDK session. You do not write that introduction yourself; Claude Code supplies it. It is the line that introduces CLAUDE.md files when Claude Code adds them to the conversation as a system reminder, meaning context that Claude Code sends outside the system prompt.